No budget does not mean no progress on a slow Claude API application. The calling code can be read, and existing timing logs can be studied to find where the wait comes from, all without spending API money. What must pause is the part that sends requests in order to time a change, because each of those calls is charged. That remaining part, the paid measurement, is prepared as one step ready for the developer to approve.